**I know I can't turn thinking off on Claude Opus 5.5, but I'm explicitly *enabling* it and still get a 400. Why would that fail?**

Both explicit settings are rejected. Claude Opus 5.5 (`claude-opus-5-5`) launched on September 22, 2026 with always-on adaptive thinking, and each of these returned a 400 error:

```
thinking: {"type": "disabled"}
thinking: {"type": "enabled", ...}
```

The fix is to omit the `thinking` field from the request. Thinking still happens, because on this model it can't be disabled. If you were using the `enabled` form to influence how much the model thinks, move that job to the effort parameter, which controls thinking depth on Claude Opus 5.5.